**Three nested levels when Java code calls Claude inside a span**

Why would an operation such as `summarize_issues` show Claude API activity underneath it in an OpenTelemetry trace? The reason is where the call was made. Java code that invokes the Anthropic SDK while the `summarize_issues` span is current produces this nesting, from outermost to innermost:

1. The application's own span, `summarize_issues`
2. The SDK span
3. The API span

Making the application span current before the SDK call is what attaches the API span to the application's trace.